Automated requests to the SEC must carry a contact identity, according to the Research Desk workshop's instructions for the `edgartools` Python package. There are two equivalent ways to supply one: export `EDGAR_IDENTITY` as an environment variable before Python runs, or import `set_identity` from `edgar` and pass it the identity string. Whichever is chosen, the `edgartools-sec-data` skill in anthropics/cwc-workshops places this step ahead of any other call and repeats it each session.

```python
from edgar import set_identity
set_identity("Research Desk workshop attendee@example.com")
```